A person who set an effort level in a typed Claude chat and then started speaking should not assume that the same level still applies. The spoken side of the conversation may use another one. To check or adjust it, open the model selector during the voice conversation; when effort is listed there, it can be changed on the spot. This behavior belongs to voice mode in the Claude apps, where you speak to Claude and Claude answers aloud.